**I'm building a PHP endpoint to receive Managed Agents webhooks. I was about to write my own signature check and then decode the JSON by hand. Is there anything built in?**

The Claude PHP SDK does both jobs in one beta call. Give `unwrap` the raw request body and the request headers:

```php
$event = $client->beta->webhooks->unwrap(
    file_get_contents('php://input'),
    getallheaders(),
);
```

It checks the signature against `ANTHROPIC_WEBHOOK_SIGNING_KEY` and hands back the typed event. The alternative outcome is a thrown `Anthropic\Core\Exceptions\WebhookException`, so catch that class in your endpoint. The first argument, `file_get_contents('php://input')`, reads the body of the incoming request, and the second, `getallheaders()`, collects its headers.